`r.Message.Content` holds the content blocks of Claude's response when `r` is an `anthropic.MessageBatchSucceededResult`, the Anthropic Go SDK type for a successful Message Batches API request. To read the text, range over the blocks and assert each one with `block.AsAny().(anthropic.TextBlock)`. When the assertion succeeds, the string is in `text.Text`; blocks of other types are skipped by the `ok` check.

```go
switch r := result.Result.AsAny().(type) {
case anthropic.MessageBatchSucceededResult:
    for _, block := range r.Message.Content {
        if text, ok := block.AsAny().(anthropic.TextBlock); ok {
            fmt.Printf("[%s] %s\n", result.CustomID, text.Text)
        }
    }
}
```